**Q: I handle `restriction` and `ban` enforcement actions from Claude's User Profiles API, and my fallback treats any other type as a restriction. Is that the intended behavior?**

Yes, your fallback is the one Anthropic's API reference asks for. A `UserProfileEnforcementAction` is a limit that Anthropic has placed on the entity a user profile represents and has not yet resolved. It is discriminated by `type`, which is either `restriction` (a `UserProfileEnforcementActionRestriction`) or `ban` (a `UserProfileEnforcementActionBan`). More types may be added, and a `type` you do not recognize should be read as `restriction`.